**New here. The model info has `max_input_tokens` and `max_tokens`. Aren't those the same thing?**

They describe different limits. In the Claude Models API, `max_input_tokens` is the largest input context window the model has, measured in tokens, so it tells you how much input fits. The `max_tokens` field is the ceiling for the request parameter of the same name: it is the highest value you can set `max_tokens` to when using that model. Either field can be null, which means code that reads them from `GET /v1/models` should check for null before comparing numbers or doing arithmetic.